**Q: My status line program in Claude Desktop gets a field called `total_cost_usd`. Is that what our provider will actually charge us for the session?**

Not necessarily. In Claude Desktop on third-party (3P), the status line is one line of text above the message box, printed by a program you install. It needs version 4.4212.0 or later and the `sessionStatusLine` key. That program receives a line of JSON on standard input, and `cost.total_cost_usd` in it is the session's estimated cost so far. The figure is for display only and can differ from your provider's bill.

The value is a number in US dollars with up to six decimal places and no exponent:

```json
{"session_id":"test","cost":{"total_cost_usd":1.24}}
```

Claude Desktop includes it only while `inferenceModelPricingEnabled` is on and the session has an estimate, so your program has to cope with input that has no `cost`.